A legal operations analyst wants to filter a patent chart spreadsheet so the trial team can see which rows are settled and which need work, and he needs the full list of possible values. Each cell of a patent chart built with the `/claim-chart` skill in Anthropic's litigation-legal plugin gets one of eight states, assigned in Step 3 of the patent workflow:

- `mapped`
- `mapped-doe`
- `partial`
- `not-found`
- `needs-evidence`
- `construction-dependent`
- `anticipation`
- `obviousness-combination`

State is a separate column from the mapping label. In the skill's sample row, the mapping is `literal-construction-dependent` while the state is `mapped`. Filtering on `needs-evidence` is a useful start, since the skill treats the needs-evidence list as the priority output of a patent chart.